**Pulling tunnel client log lines from all gateway pods**

Rather than opening each pod's log by name, an operator of a Helm-based MCP tunnel in Claude Enterprise can select the pods by label. The label is `app.kubernetes.io/component=gateway`, the container to read is `tunnel-client`, and the lines of interest after a forward proxy setup contain `relay authenticated` or `at capacity`. The value after `-n` is `mcp-tunnel` unless the install uses another install name, in which case that name goes there. Together these give the log command:

```bash
kubectl -n mcp-tunnel logs -l app.kubernetes.io/component=gateway -c tunnel-client --prefix --tail=-1 |
  grep -E "relay authenticated|at capacity"
```